**Q: New to this. If I run `/heapdump` in Claude Code, does the snapshot include my conversation?**

By default it leaves message text out, as of Claude Code 2.1.359 (January 5, 2027). That release changed `/heapdump`, which produces a heap (memory) snapshot, to omit the text of messages.

The snapshot is not stripped of everything, though. It keeps sizes and the names of classes, functions and properties, and those names can come from your data.

When you do want the message text in the snapshot, add the flag:

```
/heapdump --with-text
```

Plain `/heapdump` gives the version without message text, and `claude --version` tells you whether your installation has this change.